**Q: Claude Desktop won't open an .msix file for me. Bug?**

No, the refusal is intended. Claude Desktop v5.1231.0 (2026-11-10) changed file opening to refuse Windows file types that install or apply something at a double click. The release listed these types:

- .msix and .appx, including their bundles and encrypted forms
- .msu
- .ppkg
- .xbap
- .gadget
- .sct
- themes, styles and troubleshooter packs

An .msix file is on that list, so the app declines to open it. You would see the same result with a Windows theme, a troubleshooter pack or an .msu file.